**Q: Should I keep one analysis agent alive for the whole Claude hill-climb so it remembers everything? And is it needed every round?**

Neither. When hill-climbing a Claude-powered app on an eval, spawn **one fresh analyzer subagent** per round with the Claude Code Task tool. The analyzer reads train-split traces and proposes a change, and using a fresh one each round keeps the outer session from accumulating transcript content in its own context.

Some rounds don't need it at all. If the next change is already clear, because the user named a specific fix or the last round's result points straight at one, skip the analyzer and write that round's `vN/change.md` directly.